**Does Claude's download dialog expire after a minute?**

*I keep seeing `Request timed out` from my MCP App when testers leave the download prompt sitting there. I take it Claude expires the dialog after a minute?*

Claude isn't the one timing out. It sets no time limit on the **Download file** dialog, the confirmation that users see when your app calls `app.downloadFile`. The limit belongs to the MCP Apps SDK, which stops waiting for a result after 60 seconds by default. At that point the promise rejects with an error whose message includes `Request timed out`. The dialog can stay open with a working **Download** button afterward. If your users need more time, pass a `timeout` in milliseconds in the second argument to `app.downloadFile`.